Agents is the last module before the final assessment in "Claude with Amazon Bedrock", a Claude Academy course. Its lessons are Claude Code in action, enhancements with MCP (Model Context Protocol) servers, parallelizing Claude Code, automated debugging, Computer Use, how Computer Use works and qualities of agents. The course outline lists these seven lessons in that order.